**Q: Which header do I send to use memory stores with sandboxes on my own infrastructure, and can I skip it by choosing a newer model such as `claude-opus-5-6`?**

Send the beta header `managed-agents-2026-04-01`. Picking a different model doesn't remove the requirement, because memory stores in self-hosted sandboxes are in beta on every model, `claude-opus-5-6` included.

The feature is offered on the Claude API through Claude Managed Agents. A self-hosted sandbox is one where your own worker downloads each store and syncs the agent's changes back, so you also need a worker that mounts memory stores: `ant` CLI 1.33.0 or later, or `EnvironmentWorker` from the Python, TypeScript or Go SDK.